When a harness already attaches `context_management` to its Claude API calls and then adds on-demand summarization, one combination has to be avoided. The request that asks for the summary cannot also include `context_management`, so a shared request builder needs to omit it for that call. The field that triggers the summary, and that is kept apart from `context_management`, is `compaction`, sent as `"compaction": {"type": "summarize"}` with the `compact-2026-09-04` beta header.